**Running qc_analysis.py from single-cell-rna-qc**

`scripts/qc_analysis.py` is the complete quality control pipeline of single-cell-rna-qc, a single-cell RNA-seq skill in Anthropic's Bio-Research plugin (anthropics/knowledge-work-plugins). It takes the data file as its argument and detects the file format automatically, loading it appropriately:

```bash
python3 scripts/qc_analysis.py input.h5ad
# or for 10X Genomics .h5 files:
python3 scripts/qc_analysis.py raw_feature_bc_matrix.h5
```

The script requires anndata, scanpy, scipy, matplotlib, seaborn and numpy.